**Troubleshooting: a task can't use a Cowork project folder**

This entry applies where an organization deploys Claude Desktop with its own model provider.

**Symptom: a task on your computer, started from New with a project selected, lacks one folder.** Such a task can use the project's files and its folders on your computer, with four exceptions:

- a folder on a network drive (on a Mac, on any other disk);
- a folder reached through a symbolic link;
- a folder that came with an import, or that you added in an older version of Claude Desktop, until you add it again;
- a folder that doesn't answer in a second or two.

The app tells Claude which folders are missing, unless your first message is a command such as `/compact`.

**Symptom: the task has only one folder.** The task gets that folder and the project's files alone in three cases: a link or another app has opened New at a project's folder since you started Claude, a link gave words of your message, or the folder is one you have to add again. If two projects share a first folder, the task gets only the folder, and Claude isn't told.

**Fix for both:** add the folder to the task, or start the task from the project's page.

**Symptom: a scheduled task changed after you removed a folder.** Removing a folder from the project also stops scheduled tasks that Claude set up there from using it. The exception is a task's first folder, which the scheduled task goes on using. The project's list of scheduled tasks says whether a one-time task's run failed, is still running or waits for you. If your organization has turned on the project coordinator, it reports the same for the last run of a repeating task that is on.